# Questions and answers: tool activity in Inference hooks transcripts

Inference hooks let a Claude Enterprise organization's AI security server allow or deny governed requests. The server receives frames whose `messages` array holds content blocks, including tool calls and results.

**Where are a call's arguments?**
They are in the `input` field of the `tool_use` block, next to `tool_name` and `id`.

**Why does `tool_info` appear only sometimes?**
This object, which says who runs or provides the tool, is present only on tool call frames. Those are sent before tool calls run, in organizations with **Validate tool calls** on. On other frames the field is left out rather than set to `null`.

**Must a policy find the original call to learn which tool produced a result?**
No. A `tool_result` block carries `tool_name` itself. It also has `tool_use_id`, which equals the call's `id`, and `is_error`, which reports whether the call failed.

**What if a tool returns an image?**
The result's `content` is text, with parts joined by newlines. A placeholder marker stands in for each binary part, and raw bytes are never sent.

**Is there one result per call?**
Not always. With async tools, an application can answer a call right away and deliver the real output after the conversation has moved on. Each arrives as a `tool_result` block with the same `tool_use_id`, so store a list per ID. The API can also add short text for Claude, such as a header in a result or a prefix on every line of late output. Rules tied to line starts or spanning lines can miss it, so match within a line where possible.

**Can the server read tool definitions?**
No. The transcript includes calls and results up to the current model call, but never tool definitions, system prompts, Claude's hidden reasoning, or raw file bytes.